A project that runs in-process MCP servers with the Claude Agent SDK for Python can use either a 1.x or a 2.x release of the `mcp` package, within the range `mcp>=1.23.0,<3.0.0`. On every mcp version, camelCase and snake_case hint names are both valid in `claude_agent_sdk.ToolAnnotations`, and mcp 2.x is the line on which tool cancellation on interrupt is supported. These capabilities came with SDK release 0.2.140 as its MCP 2.x support.